**The descope-auth skill**

`descope-auth`, part of the Descope plugin in the Claude marketplace, integrates Descope authentication into applications. It is intended for implementing login, signup, passwordless auth (OTP, Magic Link, Passkeys), OAuth, SSO or MFA. OTP means one-time password, SSO single sign-on and MFA multi-factor authentication. The skill detects the framework in use and provides targeted guidance.